A pharmacy-inventory assistant's polling job has turned up a new record from Anthropic about flagged traffic. The developer sees a status, a policy category and a short list of IDs, but no prompt text to investigate.

The record is a Safety Case from the Safety Cases API, which is in beta and belongs to the Compliance API. Its `transcripts` list names the flagged messages, each by `item_id`, and every message takes a separate read. In Python:

```python
client = anthropic.Anthropic()

item = client.beta.compliance.review.items.retrieve("msg_01XFDUDYJgAACzvnptvVoYEL")

print(item.to_json())
```

The result is a `compliance_review_item` that holds the message and the sender that Anthropic recorded. On Claude Platform, this client draws on an access token with the `flagged_messages:read` scope, which can't read a message sent with a user profile. Messages expire, so the developer saves each one on arrival.